Prioritized security findings depend on a shared severity scale, so the prompt can name one: CRITICAL, HIGH, MEDIUM, LOW or NONE. Claude is then asked to post its findings in detail, with recommendations, and is allowed `mcp__github_inline_comment__create_inline_comment`, `Bash(gh pr comment:*)` and `Bash(gh pr diff:*)`. This rating system and tool set come from the Security-Focused PR Reviews example in the Claude Code Action solutions guide.

```text
Rate severity as: CRITICAL, HIGH, MEDIUM, LOW, or NONE.
Post detailed findings with recommendations.
```